**Our app previews only the top few lines of Claude's summarized thinking. Are those lines representative of the whole summary?**

On four models they are denser than the remainder. With `display: "summarized"` on the Claude API, the summaries for Claude Opus 4.6, Claude Sonnet 4.6, Claude Opus 4.5 and Claude Haiku 4.5 begin with a few lines that carry more detail than the rest, so a preview from those models overstates how detailed the full text is.

Timing also differs by model, which affects when your preview can fill. Some models stream the summary while Claude thinks. On Claude Opus 5.6 and Claude Sonnet 5.6, each block's summary arrives only after the reasoning in that block has ended.